An analyst who has spent years covering subscription software is reassigned to machinery makers and wonders whether her usual peer template still works. The comps-analysis skill, which sits in the market-researcher plugin of Anthropic's financial-services GitHub repository, has Claude select metrics by industry, and the two lists differ sharply.

For Software/SaaS, the must-have metrics are Revenue Growth, Gross Margin and Rule of 40 (Growth % + Margin %). ARR (annual recurring revenue), Net Dollar Retention and CAC (customer acquisition cost) Payback are optional. Asset Turnover and inventory metrics are skipped.

For Manufacturing/Industrials, the must-haves are EBITDA Margin, Asset Turnover (Revenue/Assets) and CapEx/Revenue. ROA (return on assets), Inventory Turns and Backlog are optional. Rule of 40 and SaaS metrics are skipped.

Her template would drop Rule of 40, required for software, and add Asset Turnover, which the skill skips for software but requires for industrial companies.